**I heard Claude Code 2.1.348 on Windows blocks any attempt to `rm` my home folder, scripts included. So I'm covered everywhere?**

No, that check is narrower. On Windows, Claude Code 2.1.348 added a check that refuses an `rm` of your home folder when it is typed directly in a Git Bash command. It does not catch the same deletion inside a script, inside `bash -c`, or in PowerShell.

One more Windows change in that release concerns Git Bash. Bash commands became faster on some slow PCs where Git Bash takes over 10 seconds to start. On those machines, `ssh` now needs an SSH agent for keys that have a passphrase.